**Docusign plugin: user and account tools**

The Docusign plugin for Claude includes four tools whose names refer to users and accounts:

- `getUserInfo`
- `getUser`
- `getUsers`
- `getAccount`

They are the first four entries in the list of 24 tools on the plugin's Claude marketplace page. All four names begin with `get`; three of them refer to users and one refers to an account.